A new site reliability engineer, Tomasz, has inherited his company's Claude API organization. Nobody left notes about where trace data is sent, and he mostly cares about the two workspaces that his on-call rotation owns.

He can find out through the Claude API's beta Telemetry Destinations endpoints. A telemetry destination is an OpenTelemetry destination registered for the organization, and one request lists them:

```
GET /v1/organizations/telemetry_destinations
```

The results come back newest first, so the destination registered most recently appears at the top. The list can optionally be narrowed to only the destinations that cover given workspaces. With that option, Tomasz sees only the destinations covering his two workspaces; without it, he sees the organization's destinations.